An empty system message that only sets the effort level can normally open `messages` or follow any turn in the Claude Messages API. Put a second system message containing `text` directly beside it, and that freedom disappears: the pair must now sit where a content-carrying system message is allowed, for example right after a `user` turn. The reason is that back-to-back mid-conversation system messages (`role: "system"` entries, supported on select Claude models) are evaluated together, and content in any one brings the placement rules onto all of them.